When Claude declines a request, Yasmin's Java screenwriting tool catches the refusal and runs a retry routine she wrote herself. She is about to test claude-fable-5 and would like the fallback handled for her. One of her deployments goes through an API provider that lacks server-side handling for this.

Version 2.39.0 of the Anthropic Java SDK, released on 2026-06-09, added support for claude-mythos-5 and claude-fable-5, with support for server-side fallbacks on refusal. For API providers that do not support server-side fallbacks, the same release added client-side fallbacks middleware.

After upgrading to 2.39.0 or later, Yasmin picks by provider: server-side fallbacks where they are supported, and the client-side middleware for the deployment where they are not. Version 2.52.0 (2026-07-24) later added a server-side fallbacks default option.